**Reviewing a plan in Claude Code's plan mode**

Plan mode in Claude Code has Claude explore without editing files and then present a plan of action. The user's job at that moment is to review the plan and decide whether it meets their criteria. If it falls short, they ask Claude to revise specific areas. Since no code has been written yet, this review is the best place to course-correct.